A support lead keeps receiving tickets saying only that meetings don't work in the company's Android app, and he wants a few buckets to sort them into before passing them to developers. The Zoom plugin in Anthropic's knowledge-work-plugins repository, a partner-built plugin for planning, building and debugging Zoom integrations, offers such a grouping. Its Meeting SDK Android lifecycle workflow divides failures into four domains:

- Initialization errors.
- Auth/signature mismatches.
- Join/start parameter mismatches.
- Device/media state mismatches.

The first three share their names with steps of the lifecycle: initializing the SDK, authenticating for SDK access, and requesting to join or start a meeting. The fourth concerns the device itself, such as permissions or camera availability. He can label each ticket with one of the four domains when he triages it.